# Design note: two kinds of timer in a Claude Code session

Claude Code can be waiting on a command or waiting on you, and each wait is configured separately.

## Waiting on a command

Every foreground Bash command has a timeout. When Claude passes no `timeout` parameter, `BASH_DEFAULT_TIMEOUT_MS` applies, two minutes by default. When Claude wants longer, it passes `timeout` with that call, capped by `BASH_MAX_TIMEOUT_MS`, ten minutes by default. Both environment variables are in milliseconds, and if the default is set higher than the maximum, the default's value serves as the ceiling. The PowerShell tool obeys these rules and reads these same two variables. Background commands in unattended sessions run under a separate time limit.

## Waiting on a person

Multiple-choice questions from the `AskUserQuestion` tool have no expiry unless you opt in. Setting `askUserQuestionTimeout` to `60s`, `5m`, or `10m`, in your user `settings.json` or through the **Question auto-continue timeout** row in `/config`, gives these questions, and only these, a time limit.

Signs that you are present hold this timer back. It does not run down while the terminal reports its window as focused, a keypress restarts it, and the last 20 seconds are shown as a countdown. On expiry the dialog closes, your existing selections are submitted, and Claude hears that you may be away from the keyboard, so it continues on its own judgment and can re-ask later.

Three situations are exempt: questions asked in a background session, in screen reader mode, or during a Remote Control connection wait until answered.